**Why is Monitor denied when I only blocked Bash?**

*My Claude Code permission settings have a rule denying Bash. I never wrote anything about the Monitor tool, so I figured it was still allowed, since each tool has its own rules. Why is it refused?*

Treating the two as fully independent is the mistake. A permission rule that denies Bash can also block the Monitor tool, and Claude Code explains why in the message:

```text
Permission to use Monitor has been denied: it runs code as Bash does, and a rule denies Bash.
```

Monitor runs code the way Bash does, so your Bash deny rule can reach it even though no rule mentions Monitor by name. When you see this text, the rule to look at is the one that denies Bash.